**My health check marks the Security posture sync as broken whenever it gets no rows. How do I prove the pipeline works?**

Change the health check first, because an empty `data` array is a valid response. Filtered to `org_security_control_attestation_updated`, the Compliance API Activity Feed returns nothing until an attestation, a person's recorded statement about a security control, is made or changed. It also holds only changes made since it began recording these activities for the organization.

To test end to end, confirm that the organization has Security posture activities, then ask someone to attest to a control. Wait a while and send the request again. The wait matters, since these activities can take longer than the feed's usual 1-minute indexing lag to become queryable.